A team lead at a logistics company is about to upgrade the Python Agent SDK in a routing tool. Her code already wraps every call in `except ProcessError`, the handler for a failed Claude Code process, and she worries that runs ending in an error result will now escape it under a new exception name.

They will not. `ResultError`, which requires Python Agent SDK 0.2.140 or later, is raised when the Claude Code process exits because the run ended with an error result message. It subclasses `ProcessError`, so her existing `except ProcessError` handler also catches it. If she later wants separate handling, the narrower clause goes first:

```python
async def main():
    try:
        async for message in query(prompt="Review the route planner"):
            print(message)
    except ResultError as e:
        print("error result:", e.terminal_reason)
    except ProcessError as e:
        print("process failed:", e.exit_code)
```